Whether Claude Code inference traffic or usage data reaches Anthropic from an organization's self-hosted control plane depends on one configuration choice, the use of the Claude API. Without that configuration, neither kind of data is sent to Anthropic by the gateway. This is how Anthropic describes the data flow of the Claude apps gateway for Amazon Bedrock and Google Cloud.